# The laptop can't reach a freshly upgraded server

Both Helm commands finished cleanly, yet the test script on a developer's laptop gets no answer. She builds a grant-application helper for nonprofits on self-hosted Claude Managed Agents on Kubernetes, and she reaches the server through a tunnel opened that morning in another terminal tab.

That tunnel is a `kubectl port-forward` command, and it was started before the servers were stopped and replaced. After the server chart and the sandbox chart are upgraded, any `kubectl port-forward` command used to reach the server has to be restarted. This is the final step of starting the new release on Kubernetes, and it applies only to people who connect this way.

She stops the old command and runs it again. Next comes the usual check: start a session and ask the agent to run a command.